After a user clicks Create key on the API keys page, the Claude Console sometimes asks where the code runs before showing the dialog. The question does not always come up. For learners in the Claude Academy course "Building with the Claude API" who do see it, the option to choose is Somewhere else.